Building a Windows image for new hires, Samuel knows that a broken organization policy can stop Claude Code from launching. He plans to leave a zero-length placeholder file until the rules are agreed and wonders whether that is safe.

It is. Claude Code refuses to start over a managed file, MDM plist, or HKLM value that can't be parsed as a JSON object, but three states of a managed source don't trigger that. An empty managed settings file counts as `{}`. A file, profile, or registry value that is absent isn't a failure, and Claude Code runs without that source. A malformed value in the user-writable HKCU registry key never blocks launch and appears as a notice in `/status` and `claude doctor`. Samuel should not copy the placeholder idea to HKLM, where an empty `Settings` value does stop startup.